Two teams at a logistics company are preparing to tune Claude-powered apps against fixed evals. The shipment-tracking team built on `runner-scaffold.mjs`, the eval runner scaffold. The route-notes team inherited a script from a former colleague. Both ask what they must verify about their requests before the first round.

The scaffold asserts two things by default: which model served the requests, taken from `model` in the response, and that request retries back off with jitter and are counted rather than absorbed. The tracking team gets both from its runner. The route-notes team has a user-supplied runner and must do the checks separately. They run one smoke case and read `model` from the response instead of their config, since silent server-side substitution invalidates every comparison, and then they confirm how their script retries and counts attempts.